Eight tools give Claude access to InfiniteWatch customer interaction data. Two of their names begin with "ask" (`ask_how_to` and `ask_infinitewatch`) and two begin with "get" (`get_examples` and `get_insights`). The other four are `analyze_trend`, `compare_channels`, `diagnose_issue` and `summarize_interaction`. Together they make up the tool set shown in the Claude marketplace for the InfiniteWatch MCP connector.